**Q: Opus 4.8 doesn't accept assistant prefill, so after Fable 5 gets cut off mid-answer I have to regenerate from scratch, correct?**

There is an exception for this case. Claude Opus 4.8 requests normally do not allow an assistant prefill (text supplied as the start of the assistant's reply). However, when a Claude Fable 5 request is blocked by a safety classifier in the middle of streaming output tokens, `stop_details` includes `fallback_has_prefill_claim: true` alongside the `fallback_credit_token`. That flag means your follow-up Opus 4.8 request may append Fable's partial output as an assistant prefill and continue from where Fable stopped. It matters when your client sends the retry; server-side fallback continues from the partial output on the same stream by itself.